Priya manages desktop software at a university department. She wonders whether leaving an old line in her configuration will go on protecting inactive sessions if she simply doesn't touch anything.

Leaving it in place won't help on current versions. From 12 pm PT on December 17, 2026, Claude Desktop version 4.16336.0 and later on third-party clouds ignore `sessionRetentionHold`, the key behind the Suspend session deletion setting. At that point the retention periods she has configured apply, and the idle sessions the hold kept are deleted for good unless she has acted. Those periods are `chatSessionRetentionDays`, `coworkSessionRetentionDays` and `codeSessionRetentionDays`. Anthropic's changelog entry of November 3, 2026 says to set all three to 3,650 days before the deadline in order to keep the sessions.